The IP allowlist Admin API (beta) edits the very list that appears on the settings page in the Claude Console or claude.ai, so there is one list, not a separate API copy. Its reach stops at the list's contents: it cannot turn the allowlist on or off. That switch belongs to someone who manages the allowlist, such as an admin or owner, who flips it in settings.